**Q: My understanding is that the connector review skill in DataHub Skills is basically a style check against ten or so rules. Correct?**

No, both the number and the scope are larger. The `datahub-connector-pr-review` skill, part of the DataHub Skills plugin in the Claude marketplace, reviews DataHub connector implementations against 22 golden standards. Its listing names six things that the review looks at: compliance, code quality, silent failures, test coverage, type design and merge readiness. Code quality is therefore only one item among several. The listing says to use the skill when reviewing connector code.